Priya administers laptops for a design studio whose inference credential comes from an internal command-line tool. She would rather have the app ask that tool for the credential than paste it into configuration by hand.

Claude Desktop on 3P, which is Claude Desktop in third-party mode, supports this with the managed-configuration key `inferenceCredentialHelper`, labelled "Helper script" in the app and available since version 1.2581.0. The value is a string: the absolute path to an executable that prints the credential, optionally with headers to add to every model request. Priya wraps her tool in a script and sets the key to its absolute path, such as `/opt/studio/get-token`.

The key is consent required. Delivered by a bootstrap server, it applies only after the user approves it, unless machine-scoped device management set that server's address or `trustBootstrapDelivery` overrides the default. Priya sets it in an MDM profile, which needs no approval.